**Q: Which beta header turns on system messages in the middle of a Claude conversation? TypeScript.**

None is needed. Mid-conversation system messages, which are `role: "system"` entries appended to `messages`, work through the regular `client.messages.create` in the Claude API TypeScript SDK. The requirement is a model that supports them, since other models return a 400 (`role 'system' is not supported on this model`).

```typescript
const response = await client.messages.create({
  model: MODEL_ID, // must support mid-conversation system messages
  max_tokens: 16000,
  system: [
    { type: "text", text: STABLE_SYSTEM, cache_control: { type: "ephemeral" } },
  ],
  messages: [
    ...history,
    { role: "user", content: userMessage },
    { role: "system", content: "Terse mode enabled - keep responses under 40 words." },
  ],
});
```

The stable top-level `system` block stays unchanged and marked with `cache_control`, while the new instruction comes last, right after the user's message.